**I want to mock the inclusion proof response from Anthropic's Access Transparency log in unit tests. What shape should my fixture have?**

Give it four fields. `GET /v1/compliance/transparency_log/inclusion` on the Compliance API answers like this:

```json
{
  "type": "transparency_log_inclusion_proof",
  "leaf_index": 41,
  "hashes": ["<base64>", "..."],
  "checkpoint": "<signed note>"
}
```

`type` is always `transparency_log_inclusion_proof`. `leaf_index` repeats the log position that the request asked for, so the fixture should match the request. `hashes` is an array of base64 strings forming the audit path. `checkpoint` is a single string holding the latest signed checkpoint, the log's signed statement of its origin, tree size and root hash. The tree size appears inside that string. Because the transparency log is in beta, the shape can change during the beta.